Single sign-on to an inference gateway from Claude Desktop needs the details of an OIDC identity provider. Five of them are strings: `issuer`, `authorizationUrl`, `tokenUrl`, `clientId` and `scopes`. The rest are the integer `redirectPort`, the boolean `appendOfflineAccess`, and `bearerTokenType`, which is either `id_token` or `access_token`. In JSON for local-file or bootstrap remote configuration, these eight fields sit under `inference.credential.oidc`. Administrators who deploy by plist or registry use the MDM object key that v1.6889.0 introduced on 2026-05-08, `inferenceGatewayOidc`.